A filter selling 5.8 units a day over 7 days and 4.1 a day over 28 days gets both numbers on its reorder line, each with a label. The 5.8 rate determines when it runs out (38 units give 6.6 days of cover), since a late order costs the sale. The 4.1 rate determines how much to buy, since one hot week does not justify a pallet. If the owner believes the spike is real, saying so gets the order resized in a single step. Anthropic's small-business plugin sets out this approach in its inventory-planner skill.